A purchasing coordinator at a furniture wholesaler spends her days in spreadsheets, slide decks, documents and email. Her manager will only approve software that has finished its testing period, so she needs to know which of Anthropic's add-ins for those Microsoft apps qualify.

Anthropic's changelog gives the status of each one. Claude for Excel, Claude for PowerPoint and Claude for Word left beta and became generally available. In the same announcement, Claude for Outlook entered public beta.

Under her manager's rule, three of the four add-ins pass: the ones for Excel, PowerPoint and Word. The Outlook add-in does not meet the rule as of that announcement, because public beta is still a beta stage. Her approval request can list the first three as generally available and mark Claude for Outlook separately as a public beta.